**The levels of spend caps in Claude Enterprise**

Claude Enterprise limits spending through caps at three levels. From widest to narrowest, they are:

1. **The organization ceiling**, the total that the whole organization can draw in a given month.
2. **Group caps**, per-member limits that every member of a group inherits.
3. **Per-member overrides**, limits set for one specific person, either above or below the number of that person's group.

The ceiling binds everything beneath it. Neither a group cap nor an override allows anyone to draw past it.

Beneath the group caps lies a baseline called the seat default limit. It is configured under Spending defaults, and it is the number a member gets before any group cap or override has been set.

The middle level is easy to misread. A group cap is not a pool of budget that members share among themselves, and it is not necessarily proportional to the group's headcount. It answers one question: how much does one member of this group typically need? This is what makes the group cap the mechanism for working at scale. An administrator sizes it to the group's typical usage, and membership then assigns the limit to each person, so caps need not be set member by member.

Membership can overlap, so a person may belong to two groups that both carry a cap. One organization-wide setting, Multi-group spend limit, also under Spending defaults, resolves that case: the organization chooses whether the higher or the lower group cap applies. Permissions behave differently. Under the permissions union rule, the broader grant always wins automatically, while for spend caps the outcome is the organization's decision and should be set deliberately.